**When Claude lists no skills from a TypeScript MCP server**

An empty skill list from a TypeScript MCP server can come from how the server is started. Passing a Streamable HTTP or stdio transport to `server.connect()` makes the server reject `server/discover`, so Claude shows none of its skills. The fix is to use `createMcpHandler` or `serveStdio` instead. Served that way, a server can leave the extension declaration, the digest calculation, and the `skills/list`, `skills/get`, and `resources/read` responses to `@modelcontextprotocol/server` 2.5.0, the MCP TypeScript SDK.